Ingrid, a backend developer, reaches Claude through her employer's LLM gateway by setting `ANTHROPIC_BASE_URL`. The gateway operator tells her that her Claude Code requests carry a longer `anthropic-beta` header, the comma-separated list of capability values, than those from a team using another connection method.

Setting `ANTHROPIC_BASE_URL` selects the Anthropic Messages format, in which Claude Code sends the full set of `anthropic-beta` values. The exception is when the developer sets `CLAUDE_CODE_DISABLE_EXPERIMENTAL_BETAS`, so that variable is the one Ingrid sets if she doesn't want the full set sent.

The other two connection methods behave differently. In the Amazon Bedrock or Google Cloud's Agent Platform format, and with sign-in to a Claude apps gateway (Anthropic's self-hosted gateway), Claude Code sends the subset of values that Amazon Bedrock and Agent Platform accept.